A data engineer wants Claude to follow her team's exact routine for checking incoming datasets, including a script she has already written. She prefers to author every file herself and asks what the underlying format is.

The format is simple. Anthropic tells developers who want full control that Agent Skills "are just folders with a SKILL.md file containing instructions in Markdown." Beyond that file, the folder can hold reference files, executable scripts or code, meaning whatever Claude needs to do the job.

The engineer creates a folder, writes her routine as Markdown in SKILL.md, and places her script and reference material alongside it. Anthropic's example internal-comms skill shows the pattern with reference files: its SKILL.md points Claude to guideline files such as `examples/3p-updates.md` inside an `examples/` directory.